**Q: I never set `prefix_mismatch_behavior` on Claude Fable 5.2. What am I getting, and wouldn't silently dropping bad blocks be cheaper than errors?**

You are getting `"error"`, the default. When a request returns a `thinking` block after the `system` prompt, `tools` or messages before it were edited, the API answers with a 400 error.

The alternative, `"drop_block"`, needs the `thinking-binding-controls-2026-08-01` beta header. It removes the affected blocks and continues without that reasoning. Don't assume that it saves money, because dropping blocks can raise output tokens. It is a stopgap for the period when you are fixing the history edits, not a long-term setting.

Monitor production under either value: watch the 400 errors with `"error"`, or the `input_transformations` entries with `"drop_block"`.